`"title"` and `"citations"` are optional keys on a `document` content block that references a Claude Files API file in a Messages API request. The first gives the document a title, such as `"Q4 Report"`. The second, set to `{"enabled": True}` in Python, enables citations. In the block below, `uploaded` is the result of `client.files.upload`.

```python
{
    "type": "document",
    "source": {"type": "file", "file_id": uploaded.id},
    "title": "Q4 Report",
    "citations": {"enabled": True}
}
```